**Q: Does Claude Code give any heads-up before my organization sign-in expires? I've never seen one in VS Code.**

Yes, from version 2.1.347 on, but not in the VS Code chat tab, which shows no warning. During the last 7 days before the end date of your sign-in to an Enterprise Admin Console organization, the notice appears in two places:

* **Interactive terminal sessions**: the start screen carries a warning like `Your organization sign-in expires in 3 days`.
* **`claude -p` with text output**: a line goes to stderr, starting with `Warning: your organization sign-in expires`.

If you work only in VS Code, run `claude auth status --text` in a terminal to see the date yourself.